Trimming configuration for a coworking space's room-booking assistant on Azure, a developer marks two lines of the Claude access rule as candidates for deletion: the tenant check and the recipient check. Each has a distinct job and should remain.

The rule is a federation rule, which Workload Identity Federation uses to decide whether a Microsoft Entra token can be exchanged for an Anthropic access token. Setting `audience` to the decoded token's exact `aud` makes the rule reject tokens issued for other applications. The `claims.tid` match is defense in depth: the issuer URL already pins the tenant, but `tid` guards against configuration drift if someone later edits the issuer record.

Neither check identifies a specific workload, even in combination, because any identity in the tenant can request a token for that audience. The `oid` match does that:

```json
"match": {
  "audience": "<APP_ID>",
  "claims": { "oid": "<OBJECT_ID>", "tid": "<TENANT_ID>" }
}
```